**Q: I rewrote files deep inside my link-mode plugin's folder, but the version in Claude Code didn't change. Isn't the version a content hash?**

Only in copy mode. For a `command` plugin source with `"mode": "link"`, Claude Code doesn't hash file contents. It takes the version from the real path of the directory your command prints and from that directory's top-level entries. The files inside those entries play no part, so editing them leaves the version as it was.

To signal new content, have your command print a different path. A `command` source is allowed to print a different path on each run. Whichever directory it prints must then stay in place while the plugin remains installed, since Claude Code loads it through links at every startup.